**My script uses `claude -p` to continue a session that was started with a different API key. That will keep working as before, won't it?**

Not by default, once a change from Claude Code 2.1.341 reaches you. That version changed `claude -p` to stop before it continues a session belonging to another account or API key. The changelog marked the change as rolling out.

Either of two options lets the run continue. One is the `--allow-account-switch` flag. The other is setting `CLAUDE_CODE_DISABLE_ACCOUNT_DIALOG=1`.